Someone who has just installed the Regulatory Counsel Plugin from anthropics/claude-for-legal, who wants to reconfigure it, or who wants to see which of its connectors really respond uses the same command for all three needs. Reconfiguring takes the flag `--redo`, and the connector re-check takes the flag `--check-integrations`. The command, which runs the `cold-start-interview` skill of `regulatory-legal`, is:

```
/regulatory-legal:cold-start-interview
```